To show how its engineers actually work with Claude Code on a daily basis, Anthropic planned a session in which attendees would set up a real code repository following the company's internal practice. Project context files, custom commands, hooks and subagents were the four pieces that participants were to configure. This session was "How we Claude Code", a workshop on the May 7, 2026 program of Anthropic's developer conference, Code w/ Claude 2026 San Francisco.